A print shop's order bot converts the model's reply to a string and searches it with regular expressions to work out which action was wanted and with what values. The patterns break often.

The Anthropic Python SDK already hands over these pieces as attributes. When Claude asks for a tool, `response.content` includes a `tool_use` content block. Its `.name` says which tool to run. Its `.input` holds the arguments, which are read by key, as in `tool_input["title"]`. Its `.id` is the value to copy into `tool_use_id` on the `tool_result` block that returns the outcome.

```python
tool_use = next(block for block in response.content if block.type == "tool_use")
tool_input = tool_use.input
result = run_tool(tool_use.name, tool_input)
tool_result = {
    "type": "tool_result",
    "tool_use_id": tool_use.id,
    "content": json.dumps(result),
}
```

`run_tool` is the shop's own function. If a response can contain several `tool_use` blocks, the code must process each one instead of only the first.